`GET /api/v2/metrics` lists tag-configured or queryable Datadog metrics, with the parameters `filter[configured]`, `filter[tags_configured]`, `filter[queried]` and `window[seconds]` (bracketed names need `curl -g`). The datadog-api skill in Anthropic's claude-tag-plugins repository names it as the replacement for the deprecated `GET /api/v1/search`, which took `q=metrics:<prefix>`. Related endpoints are `GET /api/v1/metrics`, listing actively reporting metric names given `from` in unix seconds; `GET /api/v2/metrics/{name}/tags`, for tags configured on a metric; and `GET /api/v2/metrics/{name}/all-tags`, for all tag keys and values actively reporting.